A data refresh in the middle of paging through `/v1/organizations/analytics/usage` or `/v1/organizations/analytics/cost`, Claude Platform's beta analytics endpoints, can leave your cursor expired. Code that pages through results should be ready to go back to page one and begin over. Using an Anthropic SDK iterator in place of curl doesn't exempt you from this case. The Usage and Cost Analytics API reports it as HTTP 410.